**Q: Somebody in a meeting mentioned "live artifacts" and I nodded along without knowing where to find them. Is that something I can use in Claude Cowork, or did I mishear?**

You heard correctly. Live artifacts are a feature that Claude Cowork supports, so you can use them in Cowork. Claude Cowork is the product for collaborating with Claude on shared workspaces and long-running tasks. Live artifacts are one item in its feature set, which also covers projects for organizing tasks, scheduling for recurring tasks, and a built-in browser. "Live artifacts" is the exact term to use when you look for the feature or ask about it.